# Sign-in for a Claude file upload server: TypeScript and Python side by side

Anthropic's samples for receiving uploads from Claude, built on the experimental MCP extension `io.modelcontextprotocol/files`, require sign-in but leave the sign-in pieces for you to define above the sample code. The two languages divide the job differently.

| | TypeScript (`@modelcontextprotocol/server` 2.4.0) | Python (`mcp` 2.3.0) |
|---|---|---|
| What you define | `signIn`, an Express middleware | `AUTH` and `TOKEN_VERIFIER` |
| Bad token | `signIn` responds with a `401` that names your discovery metadata | `verify_token` returns `None` |
| Valid token | `signIn` sets `req.auth` | `verify_token` returns an `AccessToken` |
| How server code reads it | `ctx.http?.authInfo` | `get_access_token()` |

**TypeScript.** The `401` covers four situations: the token is missing, it is invalid, it has expired, or it was issued for another server.

**Python.** Build `AUTH` as an `AuthSettings` from the SDK, putting your authorization server's URL in `issuer_url` and your connector's address in `resource_server_url`. `TOKEN_VERIFIER` is an object with an async `verify_token` method, and `None` is its answer for a token that is invalid, expired, or issued for another server. Leave both names in the server. If they are gone, a call that carries no token reaches your tool. The reader function comes from this import:

```python
from mcp.server.auth.middleware.auth_context import get_access_token
```

**The tool functions.** Three more names are yours in each language: `listTools`, `createTarget`, and `secondCall` in TypeScript, or `list_tools`, `create_target`, and `second_call` in Python. `createTarget` returns a signed URL and `requestState`, the string that your server creates and Claude sends back unchanged on the second call. `requestState` is tied to the signed-in user's ID, among other things, and leaves out the access token, which can change between the two calls.